A team lead at a support center is asked by her agents what their jobs will look like as automation takes on more conversations. She wants to show them how someone who builds these tools sees the division of work.

Jack Hutton of Amazon Q in Connect, the Claude-powered customer service assistant of Amazon Connect, made a prediction on this in Anthropic's case study. He said: "Businesses will use generative AI, Q included, to tackle ambiguous and highly-fluid self-service use cases. This enables human agents to focus on complex issues that require expertise, enhancing customer satisfaction and employee development." The statement is Hutton's forecast rather than a measured result. In his view, generative AI takes the unclear and shifting self-service requests, human agents concentrate on issues that need expertise, and both customer satisfaction and employee development improve.